# Four Assumptions About Old Prompts on New Claude Models, Checked Against Measurements

Anthropic's support-desk evaluation covered two migrations between earlier Claude models. It measured the effect of a prompt audit, which finds text written for a different model and is run in Claude Code as `/claude-api prompt-audit`.

**"A prompt that worked before costs the same after an upgrade."** It did not in this evaluation. Prompts written for Claude Opus 4.8 were more expensive per ticket on Claude Opus 5, while accuracy stayed where it was.

**"Trimming a prompt to save money must give up accuracy."** After the audit, Claude Opus 5 was cheaper than the unaudited version and also more accurate, by a margin outside the noise. In the move from Claude Sonnet 4.6 to Claude Sonnet 5, the audit reduced cost per ticket and accuracy held level.

**"Cautious wording is harmless."** Instructions that the newer model takes too literally show up on the bill. Dropping "verify twice" reduced Claude Opus 5's cost per ticket, and dropping "be maximally thorough" reduced it by almost the same amount. A second class of stale text harms accuracy instead. A retired thinking setting, rules that contradict each other, and a hand-built scratchpad at odds with the model's own thinking each gave accuracy back to Claude Opus 5 when taken out.

**"An automated audit will rewrite my whole prompt."** The command reports its findings, offers its edits as a diff, and states what it chose not to touch. In a sample support-desk run, the untouched items were the refund window, the tone requirement and the quality bar, which left the developer with a patch to review.